"Publishing" is the org-level setting that governs how skills and plugins for Claude Cowork reach an organization's library; admins find it by searching Organization settings for "Publishing". With "Off", users can't submit, though owners can still add items directly. With "Requires review", an owner, or anyone whose role has Libraries set to "Can manage", approves each submission under Requests before it is published. With "Open", submissions can publish without review. On Enterprise plans a default applies if no one has chosen a value, and that default isn't the same for every organization, so admins should check theirs.